**Worked example: auditing several repositories in a Claude Code project**

Priya uses a Claude Code project, the public beta feature on Pro, Max, Ultra, Team, and Enterprise plans in which Claude starts a parallel thread for each task sent to one conversation. She wants to review problems before any fixing begins.

She writes in the project conversation: "Tell me what's wrong in these repositories and don't fix anything yet." That lets her go through the findings before any of them becomes a thread.

While reading, she asks a quick question about one finding, and Claude starts a thread for it. She corrects the routing with "Answer that here instead of starting a thread."

Next she sets the pace with three messages:

* "Propose threads and wait for my go-ahead before starting them"
* "Run at most two threads at a time"
* "Don't open a pull request until I've seen the plan"

Claude saves preferences like these to project memory on its own and follows them in later cloud threads. They are instructions Claude keeps to and not enforced settings, so the two-thread limit isn't a hard cap. Priya wants the pull request rule worded exactly and applied to every thread from the start, so she adds it to the project instructions.

She then follows progress in the **Threads** tab of the Overview pane. Running threads sit under **Working**. One that needs her reply or approval, or that failed, moves to **Waiting on you**. An open pull request awaiting review puts its thread in **Ready for review**, and one queued to merge, or approved with auto-merge on, appears in **Landing**. Finished threads waiting on nothing show as **Idle**, and those marked done as **Resolved**.